**Q: I want my C# app to handle Claude API rate limits differently from server errors. Does the SDK have typed exceptions, and where do I import them from?**

Yes. Anthropic's official C# SDK keeps its exception types in the `Anthropic.Exceptions` namespace:

```csharp
using Anthropic.Exceptions;
```

The namespace includes `AnthropicApiException`, `AnthropicRateLimitException` and `Anthropic5xxException`, among others. For your case, write one `catch` clause for `AnthropicRateLimitException` and a separate one for `Anthropic5xxException`, so that the two situations get different handling. These classes are kept apart from `AnthropicClient`, which is in the root `Anthropic` namespace, so a file that catches them by short name needs this additional `using` directive.